An e-learning company took its grading repository off the list Claude can write to, yet Claude still commits to it from one Slack channel. The update had succeeded, so the developer suspects a bug.

With the Claude Tag API (beta, Claude Enterprise organizations only), removing a repository from one Claude Tag Bundle, or clearing a list, may not end access. A session can write to a repository if any of its Bundles grants write access, even when another grants only read-only access. Bundles that Claude Tag manages count too, such as a channel's own Bundle.

The developer should check every Bundle that applies to sessions in that channel for a write grant. Running sessions matter as well: updates reach them with a delay, and a session keeps what it already copied from the repository.